**Q: The review-pr command in anthropics/claude-code-action lists `gh pr merge` among its allowed tools, right?**

No. The `review-pr` command, defined in `.claude/commands/review-pr.md` in anthropics/claude-code-action, lists three GitHub CLI (`gh`) commands in the `allowed-tools` line of its frontmatter, and merging is not one of them:

```
allowed-tools: Bash(gh pr comment:*),Bash(gh pr diff:*),Bash(gh pr view:*)
```

The three are `gh pr comment`, `gh pr diff` and `gh pr view`, each written as a `Bash(...)` entry and separated by commas. They are the only entries on that line, and all three are pull request subcommands of the GitHub CLI.